**We're about to turn on Chat and Cowork unified. What should I fix in our Claude Enterprise Analytics API usage reports beforehand?**

Update any product filter. A cost or usage report filtered by product leaves out Chat and Cowork unified usage, meaning Cowork's features inside claude.ai chat, unless `products[]` includes its value:

```
products[]=chat&products[]=cowork&products[]=chat_cowork_unified
```

Expect per-product figures to shift. When a user starts using it, their usage moves out of the chat and Cowork figures and into the unified figures. Days before they started stay under chat or Cowork. Organization-wide total token usage, total cost, and overall active user counts do not change. These cost and usage report endpoints are legacy and remain supported, and new integrations should use the Usage and Cost Analytics API.